A bookkeeper at a small design studio keeps the company's accounts in Zoho Books and spends much of each week on repetitive billing chores. She wonders whether there is an existing way to automate some of that work rather than clicking through the same screens again.

The Claude marketplace on claude.com lists a Zoho Books plugin meant for this kind of task. Its listing describes it in one line: "Connect MCP to Zoho Books for automated billing and finance workflows." The plugin exposes a set of named tools covering invoices, expenses, contacts, items, taxes, orders, estimates, users and customer payments, such as `list_invoices` and `get_expense`. The listing page is at https://claude.com/marketplace/plugins/zoho-books. It also advises using plugins only from trusted developers, since Anthropic does not control which tools developers provide.